**Q: So CLUE is already hunting for threats around the clock without any alert firing?**

Not as of Anthropic's article "How Anthropic's cybersecurity team built a threat detection platform with Claude Code". At that time CLUE (Claude Looks Up Evidence), Anthropic's detection and response platform, was reactive: an event fired, and Claude investigated. Anthropic said the architecture supports something more ambitious, which it called continuous exploration. In that proactive direction, Claude agents could actively hunt for suspicious patterns instead of waiting for detection rules to trigger. Anthropic gave two examples of what the agents could look for: anomalies that don't match any rule the team has written, and behaviors that look normal individually but unusual in aggregate.